**Environment variables for Claude Code command hooks**

Four environment variables are listed for command hooks, the Claude Code hooks that execute bash commands, in the hook-development skill of Anthropic's plugin-dev toolkit:

- `$CLAUDE_PROJECT_DIR` holds the project root path.
- `$CLAUDE_PLUGIN_ROOT` holds the plugin directory and is meant for portable paths.
- `$CLAUDE_ENV_FILE` is for SessionStart only and is where env vars are persisted.
- `$CLAUDE_CODE_REMOTE` is set if running in a remote context.